A developer has inherited a Zoom integration whose notes say the app must fetch the user's ZAK. He searches the long lists under the general user permissions and finds a token call, but nothing with that name.

The call has a scope of its own. The Zoom plugin for Claude, part of anthropics/knowledge-work-plugins, has a reference of Zoom's classic OAuth scopes (named permissions an app requests), and it lists `user_zak:read` with the description "View user’s zak token". A single API is associated with it: Get the user's ZAK. The entry he found under `user:read`, `user:write` and `user_profile` is Get a user's token, which is listed as a separate API. To match his notes, he includes `user_zak:read` in the scopes the app requests.